To get Claude Code automation recommendations for a project, a user asks in natural language. A broad request such as "recommend automations for this project" or "help me set up Claude Code" works, and so does a question about one kind of automation, such as "what hooks should I use?". These are the example prompts for the Claude Code Setup plugin, Anthropic's codebase-analyzing plugin in the GitHub repository anthropics/claude-plugins-official.